Halfway through a long task, a lab technician decides to let a colleague message her Telegram bot. She doesn't want to restart anything and asks whether the change will wait until the next launch.

It won't. The Telegram plugin for Claude Code stores all of its access state in a single file, `~/.claude/channels/telegram/access.json`. The `/telegram:access` skill commands work by editing that file, and the plugin's server reads it again every time a message comes in. A change therefore applies without a restart. She can add her colleague's numeric user ID right away:

```
/telegram:access allow 412587349
```

The next inbound message is checked against the updated file. The exception is static mode (`TELEGRAM_ACCESS_MODE=static`), which holds the config as it was on disk at boot.